**Q: Solo dev, no eval suite, slow Claude API responses. Can I still use the "measured search" approach?**

Not yet. The measured search is the Claude API latency method for weighing many changes against each other, and it rests on three conditions. The project has an eval that covers the workload in question, the person running it wants many changes compared, and a budget for measuring is approved or about to be. All three have to hold. You are missing the eval, so the right move is to try one change instead. The same advice applies to a team that has an eval but cares about only a single idea, and to one that wants the broad comparison but has no measuring budget approved or on the way.